A small business owner who wants AI to collect and pull together information needs to ask for it well and needs to test the answer before relying on it. Writing prompts that point the model at business-relevant material is a Description skill. Weighing whether the resulting research is accurate, relevant and appropriate, ahead of any action, is a Discernment skill. Claude Academy teaches both in the researching with AI lesson of its AI Fluency for Small Businesses course.